**`managed-agents-2026-04-01` and Files API pagination**

`anthropic-beta: managed-agents-2026-04-01`, when sent without `files-api-2025-04-14`, gives a request the stable Files API shapes plus one compatibility allowance on `GET /v1/files`. The cursors `before_id` and `after_id` continue to be accepted, though they can't be combined with `page` or `ids[]`. The list response adds `has_more`, `first_id` and `last_id` next to `next_page`. Later Managed Agents beta versions lose this allowance and receive the plain stable shape.